Priya maintains a test harness that launches `claude` through a wrapper she can't modify. The streamed JSON leaves out what the subagents wrote and thought, and she has no way to add a command-line option to the call.

Claude Code v2.1.211 or later reads an environment variable for this case. With `CLAUDE_CODE_FORWARD_SUBAGENT_TEXT` set to `1`, subagent text and thinking blocks appear in `claude -p --output-format stream-json` output, exactly as they would with the `--forward-subagent-text` flag.

```bash
export CLAUDE_CODE_FORWARD_SUBAGENT_TEXT=1
```

The variable and the flag differ in one respect. The flag exits with an error when it is used outside non-interactive mode with stream-json output. In that situation the variable is ignored, so Priya can set it process-wide and any nested `claude` invocations keep working.